**Marketplace lists set in the claude.ai admin console**

When `strictKnownMarketplaces` and `blockedMarketplaces` are set in the claude.ai admin console, Claude Code enforces them in sessions that read server-managed settings. claude.ai checks them too, whenever anyone in the organization adds a marketplace from a git repository on claude.ai or from the Desktop app's **Customize** or **Plugins** page outside the Code tab. That includes marketplaces added for one member's account and for the whole organization. A repository the allowlist doesn't allow, or the blocklist names, is refused. Uploaded plugins aren't checked, and neither are marketplaces added before the lists were set.